**Is there a sample system prompt line that makes Claude reflect after each tool result?**

Yes. This line asks for more reasoning between tool calls, which the Claude API calls interleaved thinking:

```text
After each tool result, reflect on what it shows and plan your next step before you act.
```

Put it in the system prompt of an agent that moves on too quickly from what its tools return. With adaptive thinking on a model such as Claude Opus 5.6, Claude decides when a result needs more thought, and it often skips thinking if the next call looks obvious. The line asks for two things: a look at what the result shows, and a plan for the next step. Raising effort is the other way to get more reflection.